**Q: I'm new to self-hosting Claude Managed Agents. Does the web console run on its own port, and do I have to enable it?**

The console is a webpage that the self-hosted Claude Managed Agents server serves by default, so there's nothing to enable. It has no port of its own and uses the same address and port as API requests, which is `127.0.0.1:8400` unless you set `server.addr`.

Loading the page and using it have different requirements. Anyone who can reach that address can load the page without any credential. To do anything in the console, a person has to sign in through your identity provider. If you don't want the page served at all, you can turn the console off.